**Claude Code's session scheduler**

The scheduler behind session-scoped scheduled tasks in Claude Code, such as `/loop 5m` jobs and one-time reminders, checks every second for tasks that are due and enqueues them at low priority. A scheduled prompt fires between your turns, not while Claude is mid-response. If Claude is busy when a task comes due, the prompt waits until the current turn ends.